Ten phrases are listed as triggers for background reference on Zoom Rivet in the Zoom plugin for Claude: "rivet", "zoom rivet", "@zoom/rivet", "rivet javascript", "rivet sdk", "rivet webhook", "rivet oauth", "rivet lambda", "rivet team chat" and "rivet chatbot". They belong to the `rivet-sdk` skill, which is flagged as not user-invocable through this front matter line:

```yaml
user-invocable: false
```

The partner-built plugin lives in Anthropic's anthropics/knowledge-work-plugins repository on GitHub.